**Q: Claude API, listing skills. Page two is just `?page=2`, right?**

No. On the List Skills endpoint (`GET /v1/skills`), `page` is not a page number. It is an optional string that holds a pagination token, and the token comes from the API itself. Make the first request without `page`, read the `next_page` field of the response, and send that value as `page` in the following request:

```bash
curl "https://api.anthropic.com/v1/skills?page=$NEXT_PAGE" \
    -H 'anthropic-version: 2026-10-21' \
    -H "Authorization: Bearer $ANTHROPIC_API_KEY"
```

Here `$NEXT_PAGE` is a shell variable holding the `next_page` value from the earlier response. Repeat with each new token until `next_page` comes back as `null`, which means that no results remain.